The Zoom plugin's `zoom-oauth` skill, the Claude plugin's reference for Zoom authentication, declares its trigger phrases under a `triggers` key in the SKILL.md frontmatter. Among the entries are these:

```yaml
triggers:
  - zoom oauth
  - zoom authentication
  - server to server oauth
  - s2s oauth
  - zoom access token
  - zoom refresh token
  - authorization code flow
  - device authorization
  - pkce
  - oauth error 4709
  - oauth error 4733
  - oauth error 4735
  - redirect uri mismatch
```

The list mixes general topics, flow names and specific failures.